Workers are programs that pull work from a self-hosted Claude Managed Agents server and execute the agent's shell and file tools inside sandboxes. They operate alongside the three components that the operator runs: the server, the server's database, and those sandboxes. The server connects only to a defined list of destinations, but that list does not apply to workers. A worker gets the network access that you allow its container, VM, or other sandbox.